**How do I notice that text has ended and a tool call has begun mid-stream?**

*My agent streams Claude API replies in Python. Some replies contain prose followed by a tool call, and I want to log the boundaries.*

Watch the content-block events. A content block is one part of the message, such as text or `tool_use`, and three events track it. `content_block_start` fires when a text or `tool_use` block begins. `content_block_delta` delivers incremental content for each token or chunk. `content_block_stop` fires when the block finishes.

```python
for event in stream:
    if event.type == "content_block_start":
        print("begin:", event.content_block.type)
    elif event.type == "content_block_delta":
        if event.delta.type == "text_delta":
            print(event.delta.text, end="", flush=True)
    elif event.type == "content_block_stop":
        print("\nblock done")
```

Here `stream` comes from `with client.messages.stream(...) as stream:`.